Setup is finished for a concert-venue seating app: the assistant's configuration is stored, and so is the cloud workspace it runs in. What the Java developer lacks is the call that begins an actual piece of work, such as reviewing the seat-hold logic. In Claude Managed Agents that call creates a session. A session points by ID at an existing agent (model, system prompt and tools) and an existing environment, and it can carry a title:

```java
var session = client.beta().sessions().create(SessionCreateParams.builder()
    .agent(agent.id())
    .environmentId(environment.id())
    .title("Quickstart session")
    .build());
System.out.println("Session ID: " + session.id());
```

Here `agent` came from `client.beta().agents().create(...)` and `environment` from `client.beta().environments().create(...)`, both in the Java SDK's beta namespace. The agent has to exist before the session is created. `.agent(...)` also accepts a typed `BetaManagedAgentsAgentParams` value.